# Tunnel certificates in the Admin API

An MCP tunnel can have certificates registered on it, and Anthropic's Admin API offers a beta operation for viewing them. The operation is named List Tunnel Certificates and answers `GET` requests at `/v1/organizations/tunnels/{tunnel_id}/certificates`. It has deprecated status. Its replacement is `/v1/tunnels` on the Claude API, and the Admin API version is due for removal once a migration window has passed.

The collection behind the operation is small. At most two certificates are active on a tunnel, which is why the list is not paginated. An optional `page` query parameter of type string is defined all the same, but a caller has no need to walk through pages.

Each certificate is a JSON object. A sample one carries these fields:

| Field | Sample value |
|---|---|
| `id` | `tcrt_01JmWq4ZxnBvR7tKpY2sLdH9` |
| `type` | `tunnel_certificate` |
| `tunnel_id` | `tnl_01Hx9Kp2RtQvMn3sWbYdLcF8` |
| `created_at` | `2024-10-30T23:58:27.427722Z` |
| `expires_at` | `2024-10-30T23:58:27.427722Z` |
| `archived_at` | `2024-11-01T23:59:27.427722Z` |
| `fingerprint` | `9f86d081884c7d659a2feaa0c55ad015a3bf4f1b2b0b822cd15d6c15b0f00a08` |

In the sample, the prefixes keep the two identifiers apart: `tcrt_` begins the certificate's own `id`, while `tnl_` begins the `tunnel_id`.

Failures come in two kinds. The general HTTP errors apply here as they do to every method. The operation also has one listed error code, `sandbox_egress_restricted`, which arrives with HTTP status 403. A client finds that code in the response body, as the value of `error.details.error_code`.